**Q: `[agent] kickoff` shows in the log of my claude-quickstarts Slack Managed Agents bridge, but no reply lands in Slack. Diagnosis?**

Check ngrok's request log for POSTs to `/managed-agents/webhook`, then match the symptom:

- **No POSTs:** an Anthropic workspace mismatch, or the webhook endpoint was not saved.
- **POSTs getting 401:** `ANTHROPIC_WEBHOOK_SIGNING_KEY` does not match.
- **`chat.postMessage failed` with `invalid_auth`:** `SLACK_BOT_TOKEN` is wrong. Check whether you copied an `xapp-` App-Level Token instead of the `xoxb-` bot token.
- **`chat.postMessage failed` with `missing_scope`:** the Slack app lacks the `chat:write` scope.

The first two concern Anthropic's webhook reaching the bridge, and the last two concern the bridge posting to Slack.